To tell a spend cap, a rate limit, a network failure and any remaining error response apart in Python, wrap the Claude Messages API call in `try` and give each case its own `except` branch, most specific first. With the latest Python SDK, the code looks like this:

```python
client = anthropic.Anthropic()

try:
    client.messages.create(
        model="claude-opus-5-6",
        max_tokens=1024,
        messages=[{"role": "user", "content": "Hello, Claude"}],
    )
except anthropic.EnforcedSpendLimitReachedError as e:
    # One error code: enforced_spend_limit_reached
    print(e.api_message)
except anthropic.RateLimitError as e:
    # Any other 429
    print(e.request_id)
except anthropic.APIConnectionError:
    # No response
    print("Connection failed")
except anthropic.APIStatusError as e:
    # Every other error response
    print(e.type, e.api_message)
```

The last class, `anthropic.APIStatusError`, is the broadest branch for error responses.